**A host overlap with a read-only Claude Tag credential**

Hosts that a Bundle's read-only credential covers can't also be covered by the credential you add or update through the Claude Tag API (beta, Claude Enterprise organizations only). The overlap yields `409` and this message:

```text
allowed_hosts: covers a host that a read-only credential of the bundle also covers
```

Use `error.details.credential_id` to find the credential in question. Removing the host from it happens in claude.ai; the alternative is dropping the host from your own request. The code returned is `credential_host_in_use`.